**Q: Who is League, the company in Anthropic's Claude Enterprise case study?**

League is a medium-sized healthcare company based in North America. It builds the consumer health experiences that health plans and providers put in front of their members. According to Anthropic's case study, League has spent almost 12 years building digital health products for organizations that answer to regulators. These include benefits navigation, care programs and member apps that run on protected health information. Because of that regulated setting, every new tool at League has to clear a high compliance bar before it touches real work.